All winter, a process engineer's comparison of machine sensor logs with production records lined up well. After the clocks changed, the same comparison put events an hour apart, and she cannot see what broke. The time-alignment reference of the `root-cause-capa` skill in Anthropic's Claude for Manufacturing plugin names this pattern: a one-hour daylight-saving offset is the classic version of timestamp misalignment between plant systems, and it is invisible for exactly half the year.

Plant systems keep time differently. The reference notes that a historian often records UTC with zone-naive timestamps, while an MES usually records local plant time. The skill's procedure is to convert every system's records onto one zone-aware timeline, name the zone in the output, apply each system's known offset, and confirm agreement on an event visible in two systems before correlating anything.